Every morning Anneliese, who administers Claude Enterprise for an architecture firm, receives a single token total per day. The partners want to know which product those tokens went to, and she has been guessing from conversations with staff.

Her report comes from the legacy `GET /v1/organizations/analytics/usage_report` endpoint, called with a `read:analytics` API key. It shows one total per time bucket because `group_by[]` defaults to no grouping. Setting that parameter breaks each bucket out by a dimension, and nine are accepted: `claude_tag_category`, `claude_tag_user_id`, `context_window`, `inference_geo`, `model`, `product`, `rbac_group_id`, `slack_channel_id` and `speed`. Anneliese picks `product`:

```
GET /v1/organizations/analytics/usage_report?starting_at=2026-04-06T00:00:00Z&group_by[]=product
```

Each bucket reports at most its top 100 groups. If she later writes a new integration, it should call `GET /v1/organizations/analytics/usage` in the Usage and Cost Analytics API.